**Q: I'm reading through anthropics/k12-teacher-skills. My understanding is that the differentiation skill's subject reference files are required reading rather than optional extras. Is that so?**

Yes, loading the matching file is mandatory. In Step 0, the `k12-lesson-differentiation` skill requires Claude to detect the subject from the lesson or the request and then read the file for it:

- math → `references/math.md`
- ELA → `references/ela.md`
- science → `references/science.md`
- social studies → `references/social_studies.md`

These files carry the pedagogy for Steps 1 and 3. Each holds source-lesson identification, curriculum detection, the eight differentiation rules R1–R8, the document content templates and the differentiation.json mapping. The paths are relative to the folder containing the skill's `SKILL.md`.